# A letter to a first-time Skill author

You are about to package our pricing rules as a custom Agent Skill for the Claude API: a folder with a `SKILL.md` file plus scripts and resources, which Claude uses through the code execution tool. Here is what to plan for.

Write the scripts for a closed environment. Skills run in the code execution container, which has no network access, so a script cannot call an external API for live rates. Nothing can be installed at run time either, so import only packages that come pre-installed. Unless a request specifies an existing container ID, it starts in a fresh, isolated container.

Packaging depends on one header. Our upload tool no longer sends `skills-2025-10-02`, so `SKILL.md` may sit at the root of the upload. A tool that still sends that beta header needs every file inside a top-level directory named after the Skill's `name`. The stored paths come out the same either way.

The label is flexible. Without the beta header it is called `display_name`, runs up to 255 characters, and may duplicate another Skill's label. Omit it and the API derives one from the `name` in `SKILL.md`. Older scripts mention `display_title`, the beta field, limited to 64 characters and unique within a workspace.

Finally, tell callers which Skills to list beside yours. Custom domain logic combined with document generation is a good reason to send more than one, as are Excel analysis with PowerPoint slides and Word reports with PDF export. A request that only needs a price should list your Skill alone, since unused Skills affect performance.